**Q: Sessions I start by hand on our self-hosted environment have our claude.ai connectors, but the ones dispatched from the CLI don't. Is the session failing to fetch them?**

The session never fetches them. In Claude Code self-hosted environments (public beta, Team and Enterprise plans), connector delivery is server-driven: the child process's OAuth token has no scope for retrieving connectors, so it doesn't try. When your organization has connector delivery enabled, Anthropic's control plane sends your configured claude.ai connectors as server-provided MCP configuration routed through `api.anthropic.com`, and only to sessions created interactively.

Programmatically created sessions, CLI dispatches among them, get no connectors. Give them MCP servers another way, such as `claude mcp add --scope user` in the runner image, a committed `.mcp.json`, or `--mcp-config` in a wrapper script.